**Needs approval, set by a member, in Claude Tag channel threads**

**Needs approval** is a permission a member can put on a tool from a personal connector, meaning a connector on their own claude.ai account. Despite the name, in a Claude Tag Slack channel thread where the member has allowed the task, Claude uses the tool without asking when it helps with what the member requested. Auto mode stops actions that look risky or uninvited, such as creating a ticket the member didn't ask for. Auto mode in Cowork handles **Needs approval** the same way.